Copying model details by hand into a configuration file is one way to tell a program what a Claude model supports. A different approach has the program ask for them. A tool that works with both Claude Sonnet 5.6 and Claude Opus 5.6, for instance, could query each model's limits and capabilities from code. The Claude API provides this lookup through the Models API, described at https://platform.claude.com/docs/en/api/models/list.